To see the Zoom Video SDK UI Toolkit, a pre-built low-code video chat interface, in a particular web framework, pick the GitHub sample for that framework. A Vanilla JS project corresponds to `zoom/videosdk-zoom-ui-toolkit-javascript-sample`, whose name says "javascript". Vue.js developers want `zoom/videosdk-zoom-ui-toolkit-vuejs-sample`. For Angular the repository is `zoom/videosdk-zoom-ui-toolkit-angular-sample`, and for React it is `zoom/videosdk-zoom-ui-toolkit-react-sample`. The Zoom plugin for Claude lists these in its `video-sdk` skill.